**Code review queued...** is the title on the **Claude Code Review** check run that confirms Code Review, Claude's managed GitHub review service, accepted your review request. Once the review starts, the title changes to **Code review in progress...**. If a review is already running on the pull request's latest commit, wait until it finishes before requesting another one.